**Q: If I add the Evernote plugin to Claude, whose account and whose permissions does it use?**

Yours, in both cases. The Evernote plugin's listing in the Claude marketplace states: "Everything happens inside your own account, under your existing permissions." That statement covers all the work done by the Evernote MCP server, the component that connects your Evernote account to your AI tools. Searching notes, editing them, moving them between notebooks, creating tags and managing tasks all take place in your own Evernote account and under the permissions you already hold there.